Every Monday a bakery owner asks Claude how her marketing is doing. During setup she chose a format for her reports, and she wonders whether this one will arrive that way or as a bare text file.

The growth-pulse skill in Anthropic's Small Business plugin (repository anthropics/knowledge-work-plugins) handles this in its delivery step. A pulse is the skill's report on whether the business's growth engine is working. Claude is told to give the chat pulse and also deliver the full pulse, which is an addition and never a replacement. The format comes from the `Output preference` entry in the owner's `## Business context` block, following a shared style guide rule kept in `../../shared/artifact-style.md`. The skill says never to default to a markdown file, so the baker gets markdown only if her stored preference asks for it.